Everyone on Jonas's team gets the same release checklist when they type `/deploy` in Claude Code, except Jonas, who gets an old procedure he wrote months ago. He has pulled the latest commit, and the team's file is in the repository.

The cause is the precedence among skill locations. A skill is a folder with a `SKILL.md` file, and Jonas has two named `deploy`:

```text
~/.claude/skills/deploy/SKILL.md    personal
.claude/skills/deploy/SKILL.md      project
```

When the same name exists in two of the enterprise, personal, and project locations, Claude Code picks enterprise over personal and personal over project. His `/deploy` therefore runs the personal copy in his home directory. Removing or renaming that folder ends the clash and leaves the name to the project skill. An enterprise `deploy` skill, deployed by his organization in the managed settings directory, would win over his personal one.